**Briefing: what Otto Travel retrieves and remembers**

*What is Otto Travel?* It is a plugin in the Claude marketplace whose stated purpose is to "Plan, book, and manage business travel." This briefing covers the information that it keeps and returns.

*What can a traveler ask about a trip that is already booked?* The Otto Travel listing offers "Trip details on demand" and gives three examples: flight times, hotel addresses and confirmation numbers.

*Which listed tools refer to existing bookings?* The tool list includes `get_bookings`, `get_booking_detail` and `cancel_booking`. These sit apart from the tools named for flights, hotels, rental cars, preferences and loyalty programs.

*Are there any other tools outside those groups?* There are two, `task_status` and `read_skill`. With them, the plugin lists 17 tools altogether.

*Does a traveler have to restate preferences for each search?* According to the listing, telling Otto once is enough. It names four kinds of preference that Otto saves for future searches:

- seat
- cabin
- airline
- hotel brand

The two tools named for this subject are `read_preferences` and `write_preference`.

*How do trip details differ from preferences?* Trip details are facts about one particular journey, such as the address of a booked hotel, and Otto supplies them when asked. Preferences describe how a person travels in general, such as a favored hotel brand, and Otto saves them for later searches after the user states them.